A bakery-supply wholesaler already has a working ordering assistant, with a system prompt about delivery days and a stock-lookup tool. The developer wants the server to start remembering conversations and asks how much of the opening call must be rewritten.

Almost none. With message threads (beta, Messages API), the first request of a thread is called the create request. It is the same request the app would send without a thread, with the full `messages`, `system` and `tools`, plus one field:

```json
"thread": {"type": "create"}
```

It goes to `POST /v1/messages` with the beta header `message-threads-2026-08-12`. The API stores the conversation, Claude's reply included, under the response `id`. The assistant saves that `id` for the next turn's `previous_message_id`. It also keeps its own copy of the messages, because no response says whether the turn was stored.